If `@Claude` has gone silent in all workspaces at once during a move to Claude Tag, do not uninstall the app. Refresh it with a reinstall, go to a channel of the workspace, send `@Claude connect` once more, and pair the workspace using the new code. This failure comes from an earlier Claude in Slack install losing its connection, which can happen on Slack Enterprise Grid.